Picture a website-building session with `claude-opus-5-6` that has just been summarized, and the user now asks for error handling. The Python client keeps working with its existing `messages` list: first the response holding the `compaction` block (the summary), then the new user turn. The follow-up call to the Claude Messages API again turns on threshold compaction, a beta feature, through `betas=["compact-2026-01-12"]` and a `compact_20260112` edit passed to `client.beta.messages.create`.

```python
messages.append({"role": "assistant", "content": response.content})
messages.append({"role": "user", "content": "Now add error handling"})

response = client.beta.messages.create(
    betas=["compact-2026-01-12"],
    model="claude-opus-5-6",
    max_tokens=16000,
    messages=messages,
    context_management={"edits": [{"type": "compact_20260112"}]},
)
```